`connect-token` is the key that holds the new connect token in a fresh Kubernetes Secret when a Helm install of a Claude Enterprise MCP tunnel has its ID corrected. First record the old Secret's name from `tunnel.connectTokenSecret`, then run:

```bash
(
  printf 'Connect token: '; read -rs TOKEN; echo
  [ -n "$TOKEN" ] && printf %s "$TOKEN" |
    kubectl -n mcp-tunnel create secret generic "tunnel-connect-$(date +%Y%m%d%H%M)" \
      --from-file=connect-token=/dev/stdin
)
```

`kubectl` prints the timestamped name, which becomes the new `tunnel.connectTokenSecret`. A different install name replaces `mcp-tunnel`. Skip this if the install's token is already on the correct tunnel's page. Research preview tunnels need release 3.0.0 or later.